# Forum thread: my search hits should be citable in a C# call to Claude

**Question.** My app searches our help site and I want Claude (`claude-opus-5-6`, Anthropic C# SDK) to cite the hit it used. Is there a block type for that? My first attempt at the message also fails to compile with CS9174.

**Accepted answer.** Use `SearchResultBlockParam`. It takes a `Source`, a `Title`, the text in `Content`, and a `Citations` setting. It has no special slot in the request and goes into the same `List<ContentBlockParam>` as the message's other blocks:

```csharp
var message = new UserMessageParam
{
    Content = new List<ContentBlockParam>
    {
        new SearchResultBlockParam
        {
            Source = "https://docs.example.com/api",
            Title = "API Reference",
            Content = [new() { Text = "Rate limit: 1000 requests per hour." }],
            Citations = new() { Enabled = true },
        },
        new TextBlockParam { Text = "How many calls can I make each hour?" },
    },
};
```

The compile error comes from mixing up two properties that are both named `Content`. The one on `SearchResultBlockParam` is written with `[...]`, as `MessageCreateParams.Messages` is. The one on `UserMessageParam` rejects a bare `[...]` with CS9174 and needs `new List<ContentBlockParam> { ... }`, which requires `System.Collections.Generic`.

**Follow-up.** It builds now. I tried `CitationSearchResultLocation` for reading the result and the name isn't found.

**Reply.** Add an s. Citations of `search_result` blocks use `CitationsSearchResultLocation`, which gives you `CitedText` and `Source`:

```csharp
switch (citation.Value)
{
    case CitationsSearchResultLocation s:
        Console.WriteLine($"{s.CitedText} ({s.Source})");
        break;
}
```

If you would rather skip the switch, the `TextCitation` union has `TryPickCitationsSearchResultLocation`. The plural also appears in `TryPickCitationsWebSearchResultLocation`. The remaining three accessors are singular: `TryPickCitationCharLocation`, `TryPickCitationPageLocation` and `TryPickCitationContentBlockLocation`.